**Preflight checklist before sending a file to Claude in a `document` block**

A `document` block is the Messages API content block that carries a file to Claude. Go through these checks in order.

1. **Identify the file type.** PDFs are supported. Plain text files such as .txt, .csv and .md can also be used directly: upload them to the Files API with MIME type `text/plain`, then reference the resulting `file_id`. Binary formats such as .xlsx and .docx are not supported in document blocks and need converting to text or PDF first.
2. **Confirm the PDF is unlocked.** Claude works with any standard PDF, provided it has no password or encryption.
3. **Add up the pages.** The ceiling is 600 pages per request, and it drops to 100 when the request's context window is under 1M tokens.
4. **Weigh the request.** On the first-party Claude API the maximum is 128 MB; other platforms may differ.
5. **Measure the request as a whole.** The page and size limits cover the entire payload. Two 60-page PDFs total 120 pages, which exceeds the 100-page limit even though each file alone is within it.
6. **Look at density.** Many small-font pages, complex tables or heavy graphics can fill the context window before the page limit is reached. Large PDFs can also fail short of that limit, even through the Files API.
7. **Shrink what is too heavy.** Try splitting the document into sections. With large files, downsampling the embedded images can help as well, because each page is processed as an image.